The sample LLM-as-judge system prompt in the anthropics/k12-teacher-skills evals README tells the judging model it will receive three inputs: the lesson-plan documents as attached files, the model's final chat response and a rubric. Its first grading rule splits the evidence by bucket, or criterion category:

```
  - Judge criteria in the `M` (Model Scaffolding) bucket against the chat
    response. Judge all other criteria against the attached documents — the
    content must actually be present in the documents, not merely claimed in
    the chat response.
```